`us-east-2` is the AWS region in which to open CloudTrail **Event history** when auditing the S3 bucket behind Enterprise Frontier Safeguards (beta) on Claude Platform on AWS. Use it regardless of the bucket's own region. Review each `AssumeRole` call into the IAM roles that your setup created; all of them should originate from the Anthropic AWS account that your setup file named. Setup files from the Claude Console name `804820989669`. Report any other caller to your Anthropic account team.